**Forum reply: "Can I add a model router and hedged requests to my Claude API chat app?"**

> *My app goes through an SDK helper. I want to route easy turns to another model mid-conversation, and fire a duplicate request when the first is slow.*

Before building either, find out whether your conversations run on a message thread, the Claude API mechanism that lets calls after the first send only new messages. You may have one without having written it, since an SDK helper or tool runner can put `thread` on the request itself. Capture a request as it leaves the client and look there; your own code won't tell you.

If a thread is active, both of your ideas collide with it, for different reasons. A thread holds part of the request fixed.

- **Changing a setting mid-conversation** clashes with it. Your router is one case. A top-level change of effort or thinking is another, and so is an edit to `system` or `tools`.
- **Sending one call twice** also clashes. Your hedged request does this on purpose, and an ordinary client retry does it too.

Go through every latency technique you use and check each against the thread's field rules and its unsupported features.

Don't count on an exception to warn you, because thread failures can be silent. Log request bytes for each call, count how many large requests occur after each conversation's first call, and put that count beside any timing you report for the router or the hedge.